**My manager can read the self-hosted Claude Managed Agents docs, but I can't. Is my account broken?** *We work at the same company, and I assumed the self-hosted option was open to anyone with a Claude login.*

Your account is probably fine. Self-hosted Claude Managed Agents is gated, so having a login isn't enough. If your manager belongs to a Claude Console organization that already has access and you are a member too, sign in to the Claude Console at https://platform.claude.com, switch to that organization, and reload the documentation page. Check the switch carefully if you belong to more than one organization. If none of your organizations has access yet, the way to request it is through your Anthropic account team.